Environment-based credentials are the default for the Anthropic PHP SDK, the library used to call Claude Managed Agents from PHP, but the constructor also accepts a key directly. Passing one is the exception and should happen only when the program must inject a specific key. The key travels in a PHP named argument of `Anthropic\Client`, spelled in camelCase as `apiKey`.

```php
use Anthropic\Client;

// $key holds the specific key that must be injected
$client = new Client(apiKey: $key);
```